**Q: Checking my understanding of the Anthropic Terraform provider: if no search or fetch results should supply fetchable URLs, I use `none` rather than an empty `only` list?**

Correct. In the `anthropic_beta_agent` resource, `web_fetch.url_sources.server_tool_results.only.tools` lists the tools whose results contribute URLs that may be fetched. That list accepts between 1 and 128 entries, each with a different name, and an empty list is rejected. Allowing no tool's results is therefore expressed with "none". Use `only` when at least one tool should contribute, and name it as "web_search" or "web_fetch".

```terraform
# No tool's results contribute
server_tool_results = { none = {} }

# Only web_fetch results contribute
server_tool_results = { only = { tools = [{ name = "web_fetch" }] } }
```